**Q: One synced plugin in our Claude marketplace is misbehaving. My plan is to hit Delete source, fix the repo, and reconnect later. Any problem with that?**

Yes, don't do that. A marketplace is the repository or catalog your plugins come from, and **Delete source** permanently deletes every plugin in that marketplace for every member of your Claude Team or Enterprise organization.

To pull one plugin temporarily, set its availability to **Not available** in **Organization settings**. That hides it from members while you fix the repository. Apply the same setting to any outer plugin whose folder contains it and, on Enterprise, to any group with its own **Group access…** setting for it. Set the availability back after the fix has synced.